Two teams at an insurance software firm merged, and Oluwaseun is giving their machine-login entries consistent labels. He tries to relabel one as `prod-deploy-pipeline`, and the Claude API answers with HTTP 409.

These entries are federation rules, which bind external OIDC identities to Anthropic. The label is the rule's `name`, a slug identifier that the `name` body parameter of the beta Update Federation Rule endpoint replaces. A slug uses lowercase letters, digits and hyphens and runs from 1 to 255 characters. It must be unique within the organization, and a duplicate returns 409, so another rule already holds the name that he chose. He picks a distinct one and retries with his `org:admin` OAuth token:

```bash
curl https://api.anthropic.com/v1/organizations/federation_rules/$FEDERATION_RULE_ID \
    -H 'Content-Type: application/json' \
    -H 'anthropic-version: 2026-10-21' \
    -H "Authorization: Bearer $OAUTH_TOKEN" \
    -d '{"name": "prod-deploy-pipeline-2"}'
```